`aws` is the `platform` value that connects the Anthropic Terraform provider to Claude Platform on AWS. The block depends on a workspace, and the first one is created in the AWS Console. Its ID goes in `workspace_id` and its AWS region goes in `aws_region`, while `aws_account_id` names the AWS account. Every argument shown here is required:

```hcl
provider "anthropic" {
  platform       = "aws"
  aws_region     = "us-west-2"
  aws_account_id = "123456789012"
  workspace_id   = "wrkspc_01AbCdEf23GhIj"
}
```